**Q: What exactly is a "client assertion" in Sign in with Claude, and do I have to be on AWS to get one?**

A client assertion is a short-lived JWT that your identity provider issues to your back end. The back end sends it to prove that a request to `auth.claude.com` really comes from your app. Confidential clients, the type for apps with a server, can use it as their authentication method in the beta for signing in with Claude.

AWS is only one option. Google Cloud and Kubernetes are other examples of identity providers. A different OpenID Connect (OIDC) provider also works as a federation issuer on one condition: it has to let you set the JWT's audience.